After hearing that some secure downloads break in the Windows sandbox, a data analyst asks whether his Python fetch scripts and repository clones will break too.

Both keep working. In Anthropic Sandbox Runtime (srt) on Windows (alpha), the failure is limited to clients that use the operating system's TLS stack, Schannel, which gets no credentials under the sandbox's restricted token. Clients that bring their own TLS stack keep working: Node, Python, Java, Go programs, and msys2 or Git for Windows `curl` built with OpenSSL.

Git for Windows itself also works, because the sandbox steers it to its OpenSSL backend by putting `http.sslBackend=openssl` in the git config that it injects. These clients take their trust roots, the certificates they accept as authorities, from environment variables.